**Q: I imported the Claude Desktop ADMX template, but I see friendly labels rather than key names. How do I tell which key a setting is, or whether it even applies to my devices?**

Read the setting's help text. A Claude Desktop configuration template presents each setting under a display name, and in the ADMX (Group Policy) template the help text states the underlying key. Help text also covers applicability: it says when a setting works in one mode only, meaning standard use through claude.ai or third-party inference through your organization's provider. It also tells you when setting that value opens Claude Desktop in third-party mode, so check it before configuring anything for devices that use claude.ai.